An `slch_` ID identifies a Slack channel in the Claude Tag API, the beta that lets Claude Enterprise organizations change Claude's Slack settings. To obtain one in Python, list channels with Slack's own workspace and channel IDs as filters, using an Enterprise Admin API key in `ANTHROPIC_API_KEY`, and store the ID that comes back:

```python
client = anthropic.Anthropic()

page = client.beta.organization.claude_tag.slack_channels.list(
    slack_workspace_id="T01ABCD2EFG",
    slack_channel_id="C05HJKL6MNP",
)

for channel in page.data:
    print(channel.id)
```